Six tools make up the tool list of a flight-planning plugin for general aviation (GA) pilots in the Claude marketplace. They are `airfield_search`, `airfield_get`, `airfield_list_by_h3`, `airfield_weather_get`, `airfield_webcam_image` and `taxonomy_list`. Together these are the full set shown under the Tools heading on the marketplace page of Airfield Directory, the plugin whose listing calls it an "AI co-pilot for flight planning."